**Looking for a tool that doesn't exist**

While building a parking-garage kiosk, a programmer wants dependable machine-readable answers from Claude and searches for something to add to the list of tools. Nothing turns up, because the Claude API doesn't provide this as a tool to declare.

The capability is called structured outputs, and it enhances the Messages API itself. The name covers two features. JSON outputs, set through `output_config.format`, control the format of Claude's reply, such as the fee summary shown on the kiosk screen. Strict tool use, set with `strict: true` on a tool, holds that tool's inputs to its schema, such as the arguments of a function that opens the gate.

The promise of valid, parseable output covers responses that finish normally. A reply that ends with `stop_reason: "refusal"` may not match the schema, and one that ends with `stop_reason: "max_tokens"` may be incomplete.